**Since our self-hosted Claude Managed Agents server sits inside our network, can agents call any MCP server there from day one?**

No. Being inside the network settles the route, but it doesn't grant permission. The self-hosted server opens its connections to Model Context Protocol (MCP) servers from within your network, which is why agents can use internal tools with no MCP tunnel involved.

Permission comes from an allowlist. The server connects only to hosts on that list, and the list starts empty, so a new install reaches no MCP servers at all. Each host you want agents to use has to be added to `mcp.allowed_hostnames` in the settings file, and the change has to be applied.